The fsi-strip-profile skill, part of the investment-banking plugin in Anthropic's anthropics/financial-services repository, pairs each data type in a strip profile (company profile) with a chart type. Multi-year revenue trends use a line or column chart. Geographic breakdowns use a horizontal bar chart. Product mix uses a pie chart with percentages. Financial comparisons use a column chart, and a stock price shown daily over one year uses a line chart.